**Q: "What an existing user sees in Terraform's terms." What does the Anthropic Terraform provider's review guide mean by that, concretely?**

REVIEW.md in anthropics/terraform-provider-anthropic spells out five symptoms that a breaking-change finding can describe:

- the validate or plan error
- the state decode error, which arises when state recorded under the old provider is decoded against the new schema
- `# forces replacement`
- a plan that is never clean
- a silent change at apply

A reviewer states the one that someone with an existing configuration or state file would run into, alongside the resource type, the attribute path and the class of break. If a pull request added `RequiresReplace` to an attribute, for instance, the finding would say that the plan shows `# forces replacement`.